In the Claude Messages API, prompt caching covers a request's full prefix in a fixed order: `tools` first, `system` second, and `messages` last. The prefix runs up to the block designated with `cache_control`, and that block is itself included. A breakpoint therefore marks where cached content ends, and everything that comes earlier in this order belongs to the same prefix.